"The preview button vanished on exactly the turns I improved," a developer tells her teammate. Their Claude-powered knitting app returns stitch charts as fenced vector markup, and she has just begun saving each chart to disk and listing it on the same turn.

Nothing is broken. The full report viewer of the `/claude-api hillclimb` workflow follows a "one slot per artifact" rule. Fenced `html`, `svg` and `json` blocks in an assistant turn normally get an automatic "> Render" toggle, but once a turn has `attachments`, the viewer suppresses that toggle for the turn's fenced blocks:

```json
{"role":"assistant","content":"...","attachments":[{"kind":"svg","ref":"v2/out/case_12.svg"}]}
```

The chart now renders inline below the turn, from the attachment, with a Hide/Show toggle. The intended pattern is to list the output once in `attachments` and let the response text remain plain source. Turns without `attachments` keep their render toggle.